Twenty minutes into a market-research run for a coffee importer, the agent cannot get into the commodity-price feed. The developer realizes that she started the session without the login for it, and she tries to patch the running session. The request is rejected.

Claude Managed Agents supplies secrets through vaults, its credential stores, and a session names the vaults it uses in `vault_ids`. That field can be set when the session is created but not through a session update. The SDK docstring for the update says: "Not yet supported; requests setting this field are rejected".

She has to create a new session with the price-feed vault included in `vault_ids`. To avoid a repeat, her launch code should work out every vault the job may need before it makes the create call.